**Q: What permissions does the built-in GitHub connector in Claude Desktop ask for at sign-in, and can I change them?**

With a registered OAuth app, the local GitHub connector in Claude Desktop on third-party inference requests `repo read:org read:user` by default. To request a different set, add the optional `scope` field to the `managedMcpServers` entry, with the OAuth scopes separated by spaces:

```json
{
  "name": "GitHub",
  "server": "github",
  "clientId": "OAUTH_APP_CLIENT_ID",
  "scope": "repo read:org"
}
```

The field requires `clientId`, so it isn't available when users connect through their GitHub CLI sign-in. It is ignored for GitHub Apps, whose permissions come from the app registration. The in-app form doesn't offer it, so set it through exported JSON or your device-management tool.